At two in the morning, the database behind a game studio's internal AI proxy stops answering. Dana, the on-call engineer, expects angry messages from developers working late, yet their Claude Code requests keep succeeding and only the logs look noisy.

She is seeing the default behavior of the Claude apps gateway's spend check, the lookup that decides whether a developer is over a spend limit. The check queries Postgres and waits at most two seconds. When the store is unreachable or the query times out, the gateway fails open: it lets the request proceed, logs warnings, and leaves the `anthropic-ratelimit-unified-*` headers off the response. Warnings in the log together with missing headers are therefore the signs to look for. This helps only while the load balancer or orchestrator still routes traffic to the gateway. Teams that prefer blocking set `enforcement.fail_closed_on_error: true`.